**One remote screen share, from Start to Stop**

This timeline follows a remote participant's screen share through `ScreenShareManager`, the C++ example class in the partner-built Zoom plugin's guide for the Zoom Video SDK on Windows. Each status change arrives in the same callback:

```cpp
void onUserShareStatusChanged(
    IZoomVideoSDKShareHelper* pShareHelper,
    IZoomVideoSDKUser* pUser,
    IZoomVideoSDKShareAction* pShareAction) override
```

The share action stands for one share stream. If either it or the user is null, the callback returns at once. Otherwise it reads `getShareStatus()` and `getShareType()` from the share action and passes control to a separate handler for each of four statuses.

1. **`ZoomVideoSDKShareStatus_Start`.** The handler obtains a canvas with `action->getShareCanvas()` and calls `subscribeWithView(mainShareWindow_, aspect)`, where `mainShareWindow_` is the window that displays shares. The share is added to the tracked list only when the result is `ZoomVideoSDKErrors_Success`.

2. **`ZoomVideoSDKShareStatus_Pause`.** According to the example, the canvas subscription stays active while the share is paused. Nothing has to be unsubscribed, and the app may choose to display a "Share Paused" overlay.

3. **`ZoomVideoSDKShareStatus_Resume`.** The handler looks up the share among those tracked. It calls `subscribeWithView` again, with `ZoomVideoSDKVideoAspect_Original`, only when the share is found and its `isSubscribed` flag is false. It then sets the flag to true.

4. **`ZoomVideoSDKShareStatus_Stop`.** For a tracked share, the handler calls `unSubscribeWithView(mainShareWindow_)` on the share action's canvas if the share is subscribed, then drops the entry from the list. Its last step is `InvalidateRect(mainShareWindow_, NULL, TRUE)`, which serves to clear the share window or show a placeholder.